Anthropic's legal-clinic plugin covers service of process and the Rule 26(f) conference in its federal plausibility bands, the rough ranges it uses to check student-entered dates. Rule 4 service of process is put at 90 days after the complaint is filed, under FRCP 4(m), and the court may extend it. The Rule 26(f) conference falls before the scheduling order, typically about 21 days before Rule 16, under FRCP 26(f), and local rules vary.